Aiko put a company-required script in front of the `claude` command on her `PATH`, yet Claude Code's background service and its agent view sessions still start without it. They launch from the binary's direct path and never look up `claude`.

`CLAUDE_CODE_PROCESS_WRAPPER` is the fit. It wraps Claude Code's own processes, including the background service, the sessions it hosts, and relaunches after an update. Aiko sets it to the script's absolute path, such as `/opt/corp/launcher`.

Claude Code then runs the launcher and hands it the Claude Code command as separate argv tokens, meaning one argument per piece instead of one combined string. The launcher does its setup and finishes with `exec "$@"`. Forking a child and exiting instead leaves an orphaned process that the background service can't track.

The variable requires Claude Code v2.1.208 or later and is ignored on Windows, which doesn't support `exec`.